Aisha manages developers at a hospice network that uses Claude Enterprise under Anthropic's Business Associate Agreement (BAA). One engineer wants to start coding tasks from a browser and check them from his phone. Another wants automated review and security checks, and a third wants to steer sessions remotely.

None of these requests falls under the BAA. Claude Code cloud sessions are not covered, including those started from Claude Code on the web or from Claude Desktop. Neither is Claude Code in the Claude mobile app. Four beta features are also not covered: Claude Code Review, Claude Code Security, Claude Code Computer Use and Claude Code Remote Control. For eligible work, Aisha can point the team to the terminal via Claude Enterprise sign-in or the Code tab of Claude Desktop, with the HIPAA configuration applied or zero data retention enabled (qualified accounts only).